Ownership hygiene is a check within `/ip-legal:portfolio --audit`, the audit mode of the portfolio skill in the ip-legal plugin of Anthropic's claude-for-legal repository. It flags assets whose `owner` is not a currently active entity according to the entity register, if one is available, because those assets may need recordal of an assignment. It also surfaces owner name inconsistencies for cleanup, meaning cases where the same entity appears across assets under different name strings.